**A marketplace lists a plugin from a separate git repo and there's no `sha` on it. Does Claude Desktop on 3P install it automatically or not?**

That depends on the marketplace. If your organization's git-hosted marketplace has a credential and no pin, a plugin listed from another repository without `sha` installs at that repository's newest commit.

In any other marketplace, Anthropic's included, automatic installation happens only when the plugin's `source` carries a full commit SHA in `sha`. Without it the plugin isn't blocked, and users can still install it themselves. So if your marketplace is pinned, or has no credential, add the full commit SHA to get automatic installation.